To find out which Zoom APIs go with a given classic OAuth scope, a developer working with the Zoom plugin for Claude can consult a category-by-category list drawn from https://developers.zoom.us/docs/integrations/oauth-scopes/. Every entry pairs a scope name, such as `billing:master`, with a one-line description and the APIs tied to it. That list is the file `skills/oauth/references/classic-scopes.md`, inside the `partner-built/zoom-plugin` directory of the anthropics/knowledge-work-plugins repository on GitHub.